Hand-written Secret manifests are how a language-school app's team has always loaded passwords into its cluster. For its new lesson-planning agent, the team would like to skip those files.

The Kubernetes install of self-hosted Claude Managed Agents needs none. Each server Secret is created by `kubectl create secret generic` with `--from-env-file=/dev/stdin`, fed by a heredoc. The install also labels each namespace to enforce the `restricted` pod security level. With `PG_PASSWORD` loaded from `secrets.env`, the server side looks like this:

```bash
source secrets.env
kubectl create namespace cma-server
kubectl label namespace cma-server pod-security.kubernetes.io/enforce=restricted pod-security.kubernetes.io/enforce-version=latest
kubectl -n cma-server create secret generic cma-server-db --from-env-file=/dev/stdin <<EOF
PGPASSWORD=$PG_PASSWORD
EOF
```

The Secrets `cma-server-keys` and `cma-server-upstream` follow the same pattern. The sandboxes' namespace, `cma`, gets the same two labels right after it is created.